**In my Claude Code SubagentStop hook I open `transcript_path` expecting the subagent's conversation, and I get the main session. Why?**

That field always refers to the main session's transcript, even in `SubagentStop` input. The subagent's own transcript is at `agent_transcript_path`, a file stored in a nested `subagents/` folder:

```json
{
  "hook_event_name": "SubagentStop",
  "transcript_path": "~/.claude/projects/.../abc123.jsonl",
  "agent_id": "def456",
  "agent_transcript_path": "~/.claude/projects/.../abc123/subagents/agent-def456.jsonl"
}
```

Switch your script to `agent_transcript_path` to read what the subagent did, and keep `transcript_path` for cases where you want the parent conversation.